**What `http_client=` accepts in the 1.x Python SDK**

`http_client=` supplies a whole HTTP client to an `anthropic` Python SDK client. From version 1.x that client has to come from `httpx2`, the fork of `httpx` that the SDK now runs on. Giving it an `httpx.Client` or `httpx.AsyncClient` from the old library raises `TypeError` at construction, so the failure shows up when the Claude API client is created rather than on a later request.

```python
import httpx2
from anthropic import Anthropic

client = Anthropic(http_client=httpx2.Client())
```